An engineering manager must decide which of several bug reports to fix first, and last quarter her team spent a week on a binary that turned out to be a demo. The vulnerability detection agent in the Claude Cookbook (April 22, 2026, Claude Agent SDK for Python) starts with a bootstrap draft, a threat model written from code alone that ends in open questions for the application owner.

When the sample run applied `claude-opus-4-7` to the practice file `canary.c`, four of those questions bore on her kind of decision:

- Does a wrapper validate the file first? An upstream parser, size cap or magic-byte allow-list could neutralize the three memory bugs.
- Are crashes monitored? The denial-of-service threats matter only if uptime is a requirement.
- Are the `A`/`B`/`C` file formats specified anywhere?
- Is the binary a test fixture or shipped to customers? That affects remediation priority and the disclosure path.